**I've verified plenty of webhooks by comparing one header string to my hash with `==`. Will that work for the signature on Inference hooks requests?**

That approach has two problems. First, the `webhook-signature` header on Inference hooks requests (a Claude Enterprise feature) can hold more than one value: it's a space-separated list of `v1,<base64>` entries. Split it, and accept the request when any entry matches yours. Second, the comparison should be constant-time.

Every entry is an HMAC-SHA256 over `{webhook-id}.{webhook-timestamp}.{raw body bytes}`, so the two other header values are signed along with the body. In Python, with `expected` as your computed `v1,<base64>` bytes and `signatures` as the header value:

```python
import hmac

valid = any(
    hmac.compare_digest(expected, candidate.encode())
    for candidate in signatures.split()
)
```